**When a Google Cloud policy can't name single accounts**

Customer-owned storage for Enterprise Frontier Safeguards (beta, Claude Platform) needs specific service accounts allowed, yet one Google Cloud sharing constraint accepts only entire organizations. One way around it is temporary: remove it from the bucket's project, run the Terraform apply, and restore it, doing the same again whenever a later apply adds or replaces a grant. The other way is to enforce `constraints/iam.managed.allowedPolicyMembers` on the project, listing your own organization plus the required accounts, and then override the organization-only constraint. That constraint is `constraints/iam.allowedPolicyMemberDomains`.